**My manager asked for three bullet points justifying an upgrade from Claude Opus 4.7 to Claude Opus 5.6. What are the hard numbers?**

These three hold up:

- **Lower base price.** Input drops from $5 to $4 per million tokens and output from $25 to $20 per million tokens, which is 20% less on each rate.
- **Newer knowledge.** The reliable knowledge cutoff, the date through which a model's knowledge is most extensive and reliable, moves from January 2026 on Claude Opus 4.7 to October 2026 on Claude Opus 5.6.
- **No loss of capacity.** Both models have a 1M-token context window and a 128K-token max output on the synchronous Messages API.

Avoid promising larger limits in your write-up, since the context window and the synchronous output cap are identical on the two models.